**Q: Which AI platform did Bristol Myers Squibb standardize on, and why that one?**

Bristol Myers Squibb (BMS) selected Claude Enterprise as its company-wide AI platform in May 2026. Anthropic's case study on the pharmaceutical company lists three reasons for the choice: the platform's agentic capabilities, its security posture for regulated environments, and its rapid pace of innovation. BMS was not new to Claude by then. It had begun using Anthropic's models in 2023, picking them at that time for their large context windows and high-quality reasoning.